**Does a second cluster need its own MCP tunnel?**

No new tunnel is required when a Claude Enterprise team installs the stack for an existing MCP tunnel again, for example on a second Kubernetes cluster. What the extra install gets is its own connect token, named after that install. The Owner leaves **Create tunnel** alone, goes to the page of the tunnel that already exists in claude.ai, and clicks **Create connect token** under **Connect tokens**.